# Questions and answers: pressing and releasing the left mouse button

These answers concern the computer toolset, the set of mouse, keyboard and screen actions defined in the Claude API's beta Messages reference.

**Which actions split a left-button press from its release?**
Two do. The `left_mouse_down` action presses the left mouse button and holds it, and the `left_mouse_up` action lets it go. Their input types are `BetaComputerLeftMouseDownInput` and `BetaComputerLeftMouseUpInput`.

**Where does the press take place?**
At the current cursor position. The description of `BetaComputerLeftMouseDownInput` reads "Press and hold the left mouse button at the current cursor position." The description of `BetaComputerLeftMouseUpInput` is shorter: "Release the left mouse button."

**How can a reader tell who invoked one of these calls?**
The tool-use blocks that carry them, `BetaComputerLeftMouseDownToolUseBlock` and `BetaComputerLeftMouseUpToolUseBlock`, each have a `caller` field of type `BetaToolUseCaller`. It identifies the invoking party, which is either the model acting directly or a server tool acting on the model's behalf. The field is optional, so a block can lack it.

**Do the press and the release share one set of config overrides?**
They have separate objects. Overrides for `left_mouse_down` belong to `BetaComputerLeftMouseDownConfig`, and overrides for `left_mouse_up` belong to `BetaComputerLeftMouseUpConfig`.

**Do other mouse actions have config-override objects too?**
Yes. The `middle_click` action has `BetaComputerMiddleClickConfig`, `mouse_move` has `BetaComputerMouseMoveConfig`, and `right_click` has `BetaComputerRightClickConfig`.